A new vendor manager at a telecom company inherits an IT services contract with HCLTech and asks what system the provider uses to handle support requests and code fixes for clients like hers. The platform is called AI Force. As Anthropic described it on October 21, 2026, AI Force is the platform HCLTech uses to run IT services for clients. It is how HCLTech delivers three kinds of work for the enterprises it serves: IT support, code remediation, and digital employee services. The name came up in the announcement of the Anthropic–HCLTech partnership because HCLTech would integrate Claude and Claude Code into AI Force. Knowing the name lets her ask HCLTech which of her company's services are delivered through that platform.